**Removing a leftover srt entry with `icacls`**

`icacls` is the command that removes an access-list entry Anthropic Sandbox Runtime (srt) left on a protected path on Windows (alpha). The reported item's `reason` gives the exact command, to be run as the object's owner or from an elevated prompt. For an explicit entry, which sits on the object itself:

```
icacls "<path>" /remove:g "*<sandbox group SID>"
```

For an inherited copy, handed down from a directory above:

```
icacls "<path>" /inheritance:e
```

After either one, run the profile grant again:

```
srt-win profile grant
```